`slack_channel_set_up_settings_conflict` can show any of these messages in the Claude Tag API (beta, Claude Enterprise organizations only):

```text
the settings changed while this request ran; read them again and retry
```

```text
the place was removed while this request ran; read it again and retry
```

```text
the channel changed while this request ran
```

In the second message, "place" means a channel or workspace. All three come with status `409` and mean that another change overlapped a Slack channel setup request.